The non-lawyer gate of the `/claim-chart` skill, in the litigation-legal plugin of Anthropic's claude-for-legal repository, applies when the user's role is set to Non-lawyer. The chart is still delivered, with a warning that it is a research draft and that serving contentions, filing a brief or relying on it for a merits opinion has Rule 11 and substantive legal consequences. An attorney in the relevant jurisdiction must review it before any legal use. A one-page brief for that attorney covers claim or patent, side, jurisdiction, phase, elements, supported/gap/needs-discovery counts and the three most load-bearing open questions.